**I've run agents on the Claude API for a while and know the cost advice in theory. Is there something hands-on that shows what each change is worth?**

Yes. Anthropic's cookbook "cost optimization on the Claude API" is a notebook you can run. It starts from a working agent, applies the cost levers one at a time, and reports cost per task after every step. You can find it at https://platform.claude.com/cookbook/cost-optimization-cost-optimization.

"Levers" here means the controls Claude Platform offers for balancing cost and intelligence. Some are free wins that leave quality untouched, such as prompt caching and trimming tokens, and others are tradeoffs, such as effort and model choice. Because the notebook changes one lever per step, you can see how much each change moves the cost per task.